A person working in Claude Mobile on an iPhone or an Android phone can choose how connected services are loaded into a chat, and so can a person working in Claude, Cowork, or Claude Desktop. This ability is open to every user of those products. The feature behind it is the set of tool access modes, found under the Tool access setting in a chat.